**`created_at` filters on List Plugins**

`created_at[gt]`, `created_at[gte]`, `created_at[lt]` and `created_at[lte]` are optional query parameters of List Plugins (`GET /v1/organizations/plugins`) in the Claude API. Each takes an RFC 3339 timestamp and bounds the results by creation time. The parameters can be combined in one request. List Plugins is available to Claude Enterprise organizations only, and not to those with HIPAA readiness enabled.

```bash
curl -g 'https://api.anthropic.com/v1/organizations/plugins?created_at[gte]=2026-03-01T00:00:00Z' \
    -H 'anthropic-version: 2026-10-21' \
    -H "Authorization: Bearer $ANTHROPIC_API_KEY"
```